An amateur photographer, Ruth, asked Claude in the desktop app how aperture affects depth of field. A neat diagram appeared inside the answer, but it was fixed at one setting. She started typing a separate question for every other value she was curious about.

One short message does the job instead. When an inline visual, meaning a diagram, chart or tool that Claude draws within its reply, comes back static and the user wants it to move, saying so is enough. Ruth can type "let me adjust this" or "make it interactive" in the same conversation, and Claude produces an interactive version. Inline visuals often include sliders, draggable points and buttons, which let her change things herself.

The feature is available on all plans during the beta, on claude.ai web and in the desktop apps. Mobile does not have it yet.